Did a person write these expected answers, did a person verify them, or did a model generate them? Anyone auditing an eval that compares Claude models needs to ask, because references taken from a model make reference-match scoring reward imitation of that model. If a model was the origin, the next question is which one. The answer is recorded as a tag for the origin of the ground truth: human-written, human-verified, or a specific model's outputs.